**Tool search and the browser toolset: all enabled members together**

An application that uses tool search may want the browser use tool's definition deferred. A mixed setup, with some enabled members deferred and others not, is ruled out on the Claude API: the setting has to come out identical for each member that is enabled. Count the members before writing the config. A `browser_toolset_20260801` entry that leaves its four optional members off has 27 enabled ones, so 27 settings are needed. The field to set in `configs` is `defer_loading`.